A sparse practice profile made of true statements is better than one forced into categories that don't match, according to the setup skill of Anthropic's ip-legal plugin. So when a lawyer works in maritime, military justice, tribal court, a pro bono panel, academic consulting, amicus-only work, public international law, international arbitration, or another area the standard settings miss, Claude is instructed to work from the lawyer's own free-form account. It then marks each template field as filled, adapted or left empty. The skill is `cold-start-interview`, in the claude-for-legal repository.